**Q: I copied my compaction hook and check `trigger === "manual"` in a `Setup` hook with the TypeScript Agent SDK. The compiler rejects it. Aren't the trigger values the same everywhere?**

They aren't. `"manual"` and `"auto"` are the `trigger` values of `PreCompactHookInput` and `PostCompactHookInput`. The input for the `Setup` event, `SetupHookInput`, also has a field named `trigger`, but its value is either `"init"` or `"maintenance"`. The field is required, so those two cases cover every `Setup` input. Confirm the event with `hook_event_name`, which is `"Setup"` here, and then branch on the two values.

```typescript
type SetupHookInput = BaseHookInput & {
  hook_event_name: "Setup";
  trigger: "init" | "maintenance";
};

function isInit(input: SetupHookInput): boolean {
  return input.trigger === "init";
}
```